**Q: Someone removed `data/` on our Compose box and nothing current was backed up. At what point do I start the Claude Enterprise MCP tunnel stack, and when does the old token go away?**

Both come late in the rebuild:

1. Create the directory:
   ```bash
   sudo install -d -m 0700 -o 65532 -g 65532 data
   ```
2. Store the connect token again, but don't start the stack.
3. Put the certificates back.
4. Create both containers again, after setup passes or after the certificate copy. Skip this if switching to a certificate authority (CA) that setup added already did it.
5. If the connect token is new, have an Owner revoke the old one.

A research preview tunnel qualifies for these steps only on release 3.0.0 or later.